Launch is Friday, and the QA lead at a career coaching company has to sign off on the new video session page. It works on the developer's laptop, but she wants to know what else should be confirmed before real clients use it.

The Zoom plugin's pre-built video UI guide has a production checklist for apps built on the Zoom Video SDK UI Toolkit. It asks that generation of the JWT (the session token) happen server-side only, and that SDK credentials live in environment variables. The component must clean up on unmount with `uitoolkit.destroy()`. The app needs error handling for network issues and loading states while the JWT is being fetched. Testing should cover Chrome, Firefox, Safari and Edge, plus mobile responsive testing if the app targets mobile. HTTPS must be enabled for production. Those eight items become her sign-off sheet.